A field technician comes home after a week of client visits with a pocket full of receipts, several long drives to claim, and no idea whether last month's refund has been signed off. If his employer uses Payhawk, the Payhawk plugin for Claude lets him deal with all of it in conversation. Employees can submit expenses and reimbursements, snap in receipts and let them auto-match, and log mileage. They can also check card balances and limits, request new cards, and track where a payment or approval stands. So the technician can add his receipts, record the drives as mileage, and ask Claude about the status of the earlier reimbursement. The plugin requires an active Payhawk account.